**When a submitted agent proxy credential starts taking traffic**

A credential submitted through a Claude Code agent proxy provisioning link waits behind a disabled rule. Traffic starts using it once an organization owner enables it, which flips that rule to enforce. The Compliance API logs this step with the flipped rule's identifier in `rule_id`, such as `"apr_01HX..."`, together with `profile_id`, `link_id` and `credential_id`. To find the step in the activity feed, filter on the type `ccr_agent_proxy_provisioning_link_enabled`:

```
GET /v1/compliance/activities?activity_types[]=ccr_agent_proxy_provisioning_link_enabled
```